Platform support for the MCP connector, the feature that links the Messages API to remote Model Context Protocol servers, is at beta level everywhere it is offered: the Claude API, Claude Platform on AWS, Claude Models on Google Cloud (Anthropic managed) and Microsoft Foundry. As for data handling, the connector is not eligible for zero data retention (ZDR). Its data is retained according to standard policy.